**Q: We use Clay at our shop rather than Apollo. How does the lead-finder skill in the Small Business plugin handle that, and will it quietly burn through my credits?**

Anthropic's lead-finder skill treats Clay as a peer of Apollo, and whichever of the two is connected runs the search. The approach stays the same and only the tool changes. With Clay, Claude uses `find-and-enrich-company` to find look-alike companies (those matching your customer profile) and `find-and-enrich-contacts-at-company` to find the people at them. On cost, the skill's sourcing guide says, "Both are metered; name the estimated credits before searching." Claude is therefore instructed to tell you the estimated credit use before the search begins.